No engineer at a chip-design firm runs Helm directly; manifests go out through Kustomize, and the stack that connects Claude to the simulation queue was installed under the name `sim-tunnel`. A developer wonders how to adapt troubleshooting commands written for other setups.

The Claude Enterprise MCP tunnel instructions follow four conventions unless a step says otherwise. Helm commands use `values.yaml` and the name `mcp-tunnel`. Docker Compose commands run in the install's deployment directory. An install with another install name uses that name in place of `mcp-tunnel` in each step and command. Installs through Argo CD or `kubectl apply`, Kustomize included, follow the Helm instructions wherever their tool has none of its own.

So this developer follows the Helm steps and swaps the name. The command `kubectl -n mcp-tunnel describe pod <pod>` becomes:

```bash
kubectl -n sim-tunnel describe pod <pod>
```